`clear_at` and `cache_control` cannot appear on the same Claude API message. A `role: "system"` message with `clear_at: "next_user_message"` (beta `mid-conversation-system-clear-at-2026-08-21`) is a one-turn reminder and is not cache-eligible, so giving it a cache breakpoint returns a 400 error. The breakpoint goes on the user turn just before it:

```json
{"role": "user", "content": [
  {"type": "text", "text": "...", "cache_control": {"type": "ephemeral"}}
]},
{"role": "system", "content": "Keep the answer brief.", "clear_at": "next_user_message"}
```